**"Execute Tool" in MCP Inspector version 2**

"Execute Tool" is the button that runs a selected tool in version 2 of the MCP Inspector, the browser-based debugger for Model Context Protocol (MCP) servers that comes with the Python MCP SDK. The same button was called "Run Tool" in version 1. Since `mcp dev` now starts version 2, "Execute Tool" is the label a developer currently sees.